Only two places for certificate authorities (CAs) exist on a Claude Enterprise MCP tunnel, so each new CA uses up one. Avoid spending a place when a CA that you made earlier for the "Your own server certificate" option is still active on the tunnel. Leave out the steps that create a CA and add it, and work from the existing CA's `ca.crt`.